**Q: Every so often a build that Claude Code runs gobbles up all the RAM on my Linux box and the whole session grinds to a halt. Anything built in to rein that in?**

There is. Claude Code 2.1.233 (August 14, 2026) added memory cgroup support for commands run through the Bash tool, controlled by `CLAUDE_CODE_TOOL_MEMORY_LIMIT`. Its purpose matches your problem: keeping a runaway build from stalling the session.

The feature is opt-in, so it takes effect only after you set `CLAUDE_CODE_TOOL_MEMORY_LIMIT` yourself. It was added for Linux, and its scope is Bash tool commands. Run `claude --version` first to make sure that you have 2.1.233 or later.